`prefix_mismatch_behavior`, found under `thinking.block_binding`, controls what happens when a Claude Fable 5.2 or Claude Mythos 5.2 request fails the Claude API's prefix check, meaning content before a thinking block was edited. It is in beta and needs the `thinking-binding-controls-2026-08-01` header. With the value `"drop_block"`, the API removes the affected thinking blocks and continues rather than returning a 400 error:

```json
{
  "thinking": {
    "block_binding": {
      "prefix_mismatch_behavior": "drop_block"
    }
  }
}
```

Use it only until the edit is fixed, since dropping blocks can raise output tokens.